**How does the loop know the desktop task is over?**

I expected a "done" action among the calls from `computer_toolset_20260801` on the Claude API, and my code has been waiting for one. What's the actual exit condition?

Watch for the absence of calls. The agent loop for computer use repeats one cycle: run the member tool calls in Claude's response, send the `tool_result` blocks back, and read the next response. Member tool calls are the `tool_use` blocks carrying `"toolset_name": "computer"`, with names like `screenshot` or `type`. As long as a response contains at least one, execute and answer it, then go around again. When a response arrives with no member tool calls, the loop ends. Error results travel back through the same cycle as successful ones.